A `guest_policy` of `restrict` stored on a Claude Tag channel or workspace is cleared when the Terraform resource's `settings` leaves `guest_policy` out. Clearing it can let Claude answer while a Slack guest is in the channel. When you declare the setting, don't reuse the API's shape. It is an object in the Claude Tag API (beta, Claude Enterprise only) and takes a different form in Terraform, which the Terraform Registry lists among each resource's arguments.